Before approving a new tool for the client onboarding team, an IT administrator named Tomasz wants an inventory of exactly what comes with it. The tool is KYC Screener, a plugin on the Claude marketplace for KYC ("know your customer") screening.

The plugin's listing names four items under "What's included". Three of them are skills:

- `kyc-doc-parse` turns an onboarding packet into structured KYC fields.
- `kyc-rules` applies the firm's KYC/AML (anti-money-laundering) rules grid to a parsed record.
- `xlsx-author` produces a .xlsx file on disk.

The fourth item is a component named `kyc-screener`. It parses a document packet, runs the firm's KYC/AML rules engine, screens against sanctions and PEP (politically exposed person) lists, and flags gaps for escalation. Tomasz should record it separately in his inventory, since its name closely matches the name of the plugin as a whole.